# Worked example: adding calls to a React app with the Zoom UI Toolkit

Suppose a two-person team wants video calls in its React application and has no resources to build a custom video UI. It needs standard features such as chat, share, participants and settings, likes Zoom-like UI consistency, and wants results in hours, not weeks. The pre-built video UI guide in the partner-built Zoom plugin for Claude recommends the Zoom Video SDK UI Toolkit, Zoom's ready-made video components, for these conditions. The guide also lists the toolkit as framework-agnostic across React, Vue, Angular and vanilla JS.

The team installs the package and its required peer dependency, React 18:

```bash
npm install @zoom/videosdk-zoom-ui-toolkit
npm install react@18 react-dom@18
```

Following the plugin's example, a `'use client'` component requests a JWT signature (the session token) from the backend inside `useEffect`, then loads the toolkit's default export and CSS dynamically:

```typescript
const response = await fetch('/api/zoom-token', {
  method: 'POST',
  body: JSON.stringify({ sessionName, userName, role: 1 })
});
const { signature } = await response.json();

const uitoolkitModule = await import('@zoom/videosdk-zoom-ui-toolkit');
const uitoolkit = uitoolkitModule.default;

// @ts-ignore
await import('@zoom/videosdk-ui-toolkit/dist/videosdk-zoom-ui-toolkit.css');
```

The backend copies `role` into the token's `role_type` field. A value of 1 makes this user a host, and 0 would make the user a participant.

Next comes the session config, in which `videoSDKJWT` receives the signature and `featuresOptions` switches features on:

```typescript
const config = {
  videoSDKJWT: signature,
  sessionName,
  userName,
  featuresOptions: {
    video: { enable: true },
    audio: { enable: true },
    share: { enable: true },
    chat: { enable: true },
    users: { enable: true },
    settings: { enable: true }
  }
};
```

The session appears inside a container `div` that the component holds through a ref.